Freeing up resources for core services is the reason William Bondurant gives for handing administrative tasks to Claude. Presentations and creative briefs are among the things his organization's communications staff fast-track with Claude connectors, and Bondurant said his meeting scheduling is now handled by Cowork rather than by him. He is the CTO of RAINN (the Rape, Abuse & Incest National Network), which supports survivors of sexual violence.